**Decision context in a Claude scenario prompt**

Decision context is a short statement of why and when a user needs an answer, such as "board call in an hour." Adding it to a chat prompt that asks Claude for budget scenarios tells Claude what kind of result is wanted. The goal it signals is seeing the shape of the scenarios fast, not building a model of the kind that would be handed to finance.